**Decision guide: making an Anthropic Interviewer interview public**

Anthropic Interviewer, the research survey tool on consumer products such as Claude Free, Pro, and Max, may offer you the option to make your interview publicly available. This guide applies to sessions completed on or after September 29, 2026.

**What agreeing allows.** Anthropic may publish the interview to support open research and public understanding. Before an interview is shared or published externally, Anthropic de-links it from your Claude account information.

**What agreeing does not guarantee.** Publication is not assured. Anthropic may decide not to share or publish an interview, for example one that does not meet its criteria.

**What is hard to undo.** Publishing carries risks, which Anthropic discusses in a blog post about these choices. If you later request deletion, Anthropic removes your transcript from its internal stores and, since you consented to public release, from its public repository. It cannot guarantee that every copy disappears, because other people may have opened the transcript in the repository and copied it before removal.

**Other forms of sharing to keep separate in your mind.**
- Anthropic may publish and share research summaries that are aggregated or de-identified.
- It may publish and share your de-identified responses, consistent with the choices you make during the session where applicable.
- It may share Study Participation Data (your responses, study metadata, associated account data and participation metadata) with select third parties such as external researchers or journalists, to support open research and inform public understanding. This too follows your in-session choices where applicable.

Agree to public release if you accept that copies made by others may outlast a deletion request. Decline if you want to avoid that possibility.